Claude Code's `telemetry` mod, a plugin built into the CLI, uses several calls on `$` beyond its session calls. They are `settings.read`, `env.get`, `fs.read`, `fs.list`, `fs.exists`, `clock.after`, `clock.sleep`, `http.fetch` and `ui.log`. With `env.get` it reads the switches and the describing variables, each by literal name, and `ui.log` writes to the debug log. Every one of these is made on the interface that the `engine.create` fold handed to the mod.